**Concurrent long-running requests in the Salesforce API**

The concurrent long-running request limit is one of the hard limits listed in the salesforce-api skill reference, part of the salesforce plugin in the claude-tag-plugins repository. A request counts as long-running when it takes 20 seconds or more. The Salesforce API allows at most 25 such requests at the same time, written in the reference as "concurrent long-running (≥ 20 s) requests ≤ 25".